**`UserProfilePrograms` (Claude API, User Profiles)**

`UserProfilePrograms` is an object in the Claude API that gives a user profile's standing in each program. A user profile is a platform's registration of an end customer, and a program is a set of capabilities or exemptions that Anthropic approves for the entity the profile represents. Anthropic may add programs. A caller that finds a key it does not recognize in the object should ignore that key.

```
UserProfilePrograms object
```